**Wildcard certificates on the MCP tunnel proxy**

A wildcard certificate on the proxy of a Claude Enterprise MCP tunnel covers the hostname of a newly added route with no further work. The certificate issued by the setup component is of this kind. If the proxy presents any other type of server certificate, it has to be renewed with one that covers the new route's hostname as well. Checking which type is in use is the first step of adding a route.